**`Client::from_env()` and the Rust call sequence (beta SDK)**

`Client::from_env()?` creates the client in `anthropic`, Anthropic's Rust crate for the Claude API, which is in beta. After `cargo add anthropic` and `cargo add tokio --features macros,rt-multi-thread`, a `#[tokio::main]` function builds the parameters, awaits the request to Claude Opus 5.6 and reads the reply with `message.text()`.

```rust
use anthropic::{
    Client,
    types::messages::{MessageCreateParams, MessageParam, Model},
};

#[tokio::main]
async fn main() -> anthropic::Result<()> {
    let client = Client::from_env()?;
    let params = MessageCreateParams::builder()
        .model(Model::ClaudeOpus5_6)
        .max_tokens(1024)
        .messages([MessageParam::user("Hello, Claude")])
        .build();
    let message = client.messages().create(params).await?;
    println!("{}", message.text());
    Ok(())
}
```